**My parser reads `agent_id` from Claude Tag Activity Feed events, and it misses the channel on Bundle attach events. Which field should it use?**

Read `scope_id` for those. The agent ID, the `cagt_` value that identifies a Slack channel or workspace, sits in a different field depending on the event:

| Events | Field |
| --- | --- |
| `ccr_agent_created`, `ccr_agent_updated`, `ccr_agent_deleted` | `agent_id` |
| `ccr_agent_proxy_profile_bound`, `ccr_agent_proxy_profile_unbound` | `scope_id` |

To identify the Bundle, read `profile_id`. Claude Tag's `ccr_agent_proxy_` events for Bundles, credentials, and rules put the Bundle's `id` there, apart from some replaced secrets. The Claude Tag API is in beta for Claude Enterprise organizations only.